**Why the settings folder swap stops in most running containers**

On an overlay or a share, which is what most running containers have, `mv` can copy a folder and delete the original rather than rename it. That behavior is why replacing `/etc/claude-desktop-ssh` by swapping folders doesn't suit every host for Claude Desktop SSH remote sessions. The fix on such a host is a rebuilt image or a remade layer in which root creates the folder and its files the way the first setup did. A file system check at the start of the commands that build `/etc/claude-desktop-ssh.new` tells the administrator to stop:

```bash
case $(stat -f -c %t /etc) in ef53 | 58465342 | 9123683e | 2fc12fc1) ;; *) echo "these lines are not for this kind of /etc"; false ;; esac
```

Its message is `these lines are not for this kind of /etc`.